**EFS on Claude Platform on AWS: own keys and access records?**

*Two quick ones. Can we bring our own encryption keys? And does the staff-access logging switch on for the whole organization?*

Yes to the first, no to the second. For Enterprise Frontier Safeguards (EFS, in beta) on Claude Platform on AWS, customer-managed encryption keys are available with AWS KMS. Attaching a key is permanent and turns off some features, so check those beforehand.

The logging you mean is Access Transparency, which records access to your data by Anthropic personnel for everything it covers. On Claude Platform on AWS it turns on for one workspace at a time, so having it on in one workspace tells you nothing about another. Recording starts within 2 hours after it turns on.